**Q: Honestly, my data is scattered across a bunch of tools and none of them connect cleanly. Am I stuck with a second-rate report from the Small Business plugin?**

No. The report-builder skill in Anthropic's Small Business plugin calls uploaded files "a first-class mode, not a degraded one", because many owners have tool sprawl and no clean connector. When no connector covers a metric, it tells Claude to ask plainly for an export, accept CSV or XLSX, and map the header columns to the metrics in the report's spec. A missing column is named specifically, as in "there's no cost column, so I can't compute margin", rather than the metric being silently dropped. The column mapping is saved in the spec for the next run, and the owner receives the same chat summary and workbook.